**Adding a second commands folder without losing the first**

An author who adds only `./extras/` to a Claude Code plugin's `commands` key will find that the files in `commands/` no longer load. To have both, name both folders in `plugin.json`:

```json
"commands": ["./commands/", "./extras/"]
```

This happens because a value in the manifest substitutes for the default location instead of extending it. The same replacing behavior applies to `agents`, `outputStyles`, `workflows`, `experimental.themes` and `experimental.monitors`, as well as `commands`.